Forty small bug reports have piled up on an online bookshop's tracker, and Mei-Ling, its only developer, cannot get to them while she builds a new checkout page.

Claude Code on the web, which Anthropic now calls cloud sessions, addresses this kind of pile. It lets a user assign multiple coding tasks to Claude, and those tasks run on Anthropic-managed cloud infrastructure. When Anthropic introduced the feature on October 20, 2025, it named three kinds of work that it considered a good fit: tackling bug backlogs, routine fixes, and parallel development work.

Mei-Ling's situation touches all three. She can hand several of the reports to Claude as separate tasks from her browser, and they run on infrastructure that Anthropic manages while she continues with the checkout page.